Tom writes product copy for a bicycle brand. In one message to Claude he pastes three paragraphs of draft text for next season's catalog and asks to see photos of similar frame styles. When images come back, he wonders whether his whole draft just went to a search engine.

It did not. Image results in Claude are powered by Bing Image Search, but users' prompts aren't sent to Bing. Claude transforms the query into a generic search request and sends that instead. One more thing can be shared: if Tom clicks a URL associated with an image, anonymized click data is also sent to Bing. Data that Bing receives is subject to Microsoft's privacy policy. Image search results are on by default on Team plans, and on Enterprise plans an Owner or Primary Owner must enable them.